**BigQuery REST API base URL and headers**

`https://bigquery.googleapis.com/bigquery/v2` is the root of every BigQuery REST API endpoint, and most endpoints are project-scoped under `/projects/{project}/...`. The bigquery-api skill in Anthropic's claude-tag-plugins repository lists the headers below. The `Authorization` header goes on every request, and the runtime injects the bearer value, so a placeholder is fine. `Content-Type` is needed on any request with a body.

```
Authorization: Bearer ${BQ_TOKEN}
Content-Type: application/json      # on any request with a body
```